An allotment society's planting advisor has a disk alert that fires whenever its notes folder goes missing. It fires several times a day, and the developer fears that members' garden histories are being erased.

Nothing is lost. In self-hosted sandboxes for Claude Managed Agents (beta, on the Claude API and Claude Platform on AWS), `/mnt/memory/<store>/` holds a temporary local copy of an attached memory store. The worker, which runs the agent's tools on your host, creates these directories on claiming a session. It removes them on a graceful stop, or on finishing with the session, which happens when:

* the session ends,
* its work item is stopped, or
* it stays idle for the worker's idle limit.

That cleanup touches only the local copies, and the memories remain in the store. The alert is watching a folder that is meant to come and go.